If a new Claude Code terminal session opens in a permission mode you didn't expect, check three places in order. A command-line flag wins, either `--permission-mode` or `--dangerously-skip-permissions`. With no such flag, Claude Code looks to `permissions.defaultMode` in a settings file. When neither applies, the built-in default decides. This sequence is for terminal sessions, and a conversation started by the VS Code extension follows a separate list belonging to the extension.